**Does systemd back off when my runner keeps failing?**

*I moved our Claude Code self-hosted runner into a systemd unit with `Restart=always`. I'm assuming the delay grows like it does on Kubernetes and Docker?*

Not by default. With `Restart=always`, systemd waits the same `RestartSec` before every restart. It makes no difference whether the runner had a failed start, exiting seconds after launch because of its configuration or host, or a normal exit after finishing its sessions and draining.

Choose a `RestartSec` value that suits both cases, and alert on the unit's restart count so someone notices repeated failures. Also note that systemd stops restarting a unit that reaches its start rate limit, five starts in 10 seconds by default. Claude Code self-hosted environments are in public beta on Team and Enterprise plans.